**Plugin name-conflict order in Claude Code terminal sessions**

The name-conflict order decides which plugin loads in a Claude Code terminal session when enabled plugins from different origins share a manifest name. From highest precedence to lowest:

1. A plugin whose id appears in managed settings `enabledPlugins`, as `true` or `false`
2. An enabled `--plugin-dir`, `--plugin-url`, or `CLAUDE_CODE_PLUGIN_DIRS` plugin
3. An installed marketplace plugin
4. A skills-directory plugin, under `~/.claude/skills/` or `.claude/skills/`
5. A plugin synced from claude.ai